**Connecting an MCP server after a Claude conversation is under way**

Sometimes an application needs an MCP server that wasn't connected on the first Claude API request. With the MCP connector, it can be brought in late, and the request must then carry two beta headers. Choose either `mcp-client-2026-11-21` or `mcp-client-2026-09-15`, and send `inline-tools-2026-09-15` alongside it. The server itself is introduced through a system message: append one with a `tool_addition` block, and define the server's `mcp_toolset` there.